To see which files belong to a session in the Claude Managed Agents beta, an SDK caller filters the Files API listing by session ID and names the beta explicitly. Session calls get the header automatically from the Anthropic SDK, but file calls do not. The TypeScript-style call below sets `scope_id` from a `session` object and passes the header value through `betas`:

```typescript
client.beta.files.list({ scope_id: session.id, betas: ["managed-agents-2026-04-01"] });
```